# Troubleshooting: Claude Tag answers in Slack channels but says your account has no access

**Symptom**

Claude Tag, which is Claude reached through `@Claude` in Slack, works in your team's channels, yet a direct message (DM) to it gets this reply:

> Your Claude account is connected, but it doesn't have access in this organization yet, usually because it needs a seat that includes Claude Code. A Claude admin can add one in your organization's settings. Once they do, mention me here and I'll pick this back up.

**Already ruled out**

Whenever channels work and DMs don't, the first check is whether your Claude account is connected, and DMing `@Claude` prompts you to connect when it isn't. This reply confirms the connection, so the problem lies elsewhere.

**Cause**

Your seat doesn't qualify for one-to-one DMs. Either of these does:

- a seat that includes Claude Code
- on the Enterprise plan, Cowork access on a **Standard** seat or a usage-based **Chat** seat

**If you thought you were in a channel**

Look at where you typed. Slack's assistant panel counts as a DM, and so does the Claude app's **Messages** tab, even though neither resembles one. The seat requirement applies in both places.

**Fix**

1. For an answer right now, mention `@Claude` in a real channel. Channel mentions don't depend on your seat type and keep working while you wait.
2. Ask your admin about your seat assignment. The right person is whoever manages your organization's Claude account at claude.ai, who often isn't your Slack administrator. If you don't know who that is, ask the person who set Claude up in your workspace.
3. After the admin adds the seat, mention Claude in the same DM and it picks the request back up.